# Worked example: putting a late result first in its message

An application that uses async tools in the Claude API's Messages API runs a slow export tool. It answered Claude's call with a running result, a `tool_result` block with `status: "running"`. After Claude's next response the export finished, and the application reported it with a late result, meaning another `tool_result` for the same call. The last entry in `messages` was:

```json
{"role": "user", "content": [
  {"type": "text", "text": "Here is the export outcome."},
  {"type": "tool_result", "tool_use_id": "toolu_example",
   "status": "completed", "content": "Exported all rows."}
]}
```

The API answered with `` `tool_result` blocks must come before other content ``. This is a 400 `invalid_request_error`, raised before Claude is called.

**Step 1: locate the content.** The location decides the fix, and there are two candidates: the `user` message that holds the late result, or a separate `user` message immediately before it. Here the text shares a message with the result.

**Step 2: reorder.** For this case, the message's `tool_result` blocks go ahead of everything else in it:

```json
{"role": "user", "content": [
  {"type": "tool_result", "tool_use_id": "toolu_example",
   "status": "completed", "content": "Exported all rows."},
  {"type": "text", "text": "Here is the export outcome."}
]}
```

An image in the text block's place would be handled the same way.

**Step 3: check the message before.** Back-to-back `user` messages are merged by the API, so text or an image in a `user` message just ahead of this one would still count as preceding the result. Lifting the sentence into an earlier `user` message would therefore have failed too. In this conversation the previous entry is Claude's response, so the reordering is the whole fix.